Disconnecting a stdio MCP (Model Context Protocol) server in Claude Code, which happens for example when your session ends, is a short process. Claude Code signals the local server process, waits briefly for it to exit, and then forces it to stop. Servers that save state or remove lock files at shutdown have to handle the signal for their platform and finish within that time. The signal and the timing differ between Windows on one side and macOS and Linux on the other.